A `CLAUDE.md` containing `@AGENTS.md` is a common workaround from before Claude Code read `AGENTS.md` directly (v2.1.277 or later), and it can stay. Remove that `CLAUDE.md` if the import is all it contains, or keep it if some of your sessions can't load `AGENTS.md` directly. A `CLAUDE.md` symlinked to `AGENTS.md`, as this command creates, needs no action:

```bash
ln -s AGENTS.md CLAUDE.md
```

You may also delete the symlink; Claude reads the content once either way.